**Q: I'm writing an MCP client with events support. Is `x-mcp-header` optional for me, and is sending the headers on the first subscribe enough?**

That depends on the transport. Under the MCP Events extension proposal (SEP-3415, created 2026-10-05), clients using Streamable HTTP MUST support the `x-mcp-header` annotation, which a server places on properties of an event type's `inputSchema`. For each annotated property that has a value in `params.arguments`, the client MUST set an `Mcp-Param-{Name}` header, encoded as the transport describes.

The first subscribe alone is not enough. The rule covers `events/poll`, `events/stream`, `events/subscribe` including each refresh, and `events/unsubscribe`.

Clients on other transports MAY ignore the annotation. Webhook deliveries, the server's POSTs to your callback URL, are not MCP requests and carry no `Mcp-Param-*` headers.